**Async tools: application code is the main safeguard**

Async tools on the Claude Messages API let Claude keep working while a slow tool call runs and its result is still to come. In an application that uses them, the application's own code is the main safeguard for risky steps such as a deploy, refund, or payment. If such a step needs an approval or a check first, that code must enforce the requirement. Claude's reading of a tool result shouldn't be relied on to hold the step back.